Claude Design prompts for a new feature work by describing the screen, the sections it contains and how those sections behave. One example asks for a SaaS settings page with account, billing, notifications and integrations sections, a sidebar nav, and each section expandable. Another asks for a clickable search with filters, faceted results and a detail panel that slides in from the right. For a whole flow, the prompt walks through the journey step by step, such as a user upgrading from a free plan to a paid plan.